**Read-only or read-write GitLab access for Claude**

A team that wants Claude Tag only to look through GitLab and answer questions, with no writes at all, should give the personal access token of Claude's account the read-only scope, `read_api`. That scope is not enough if Claude is expected to open or update an issue, leave a comment, or act on a pipeline. Those actions depend on the read and write scope, named `api`.